The Long-Horizon Coding Agent Demo (archived at anthropics/riv2025-long-horizon-coding-agent-demo) expects five GitHub Actions secrets. `AWS_ACCESS_KEY_ID` and `AWS_SECRET_ACCESS_KEY` hold an IAM user's access key and secret key. The other three are IAM role ARNs that the CDK deploy outputs: `AWS_AGENTCORE_ROLE_ARN` for invoking AgentCore, `AWS_PREVIEW_DEPLOY_ROLE_ARN` for deploying previews, and `AWS_INFRA_DEPLOY_ROLE_ARN` for deploying CDK infrastructure written by the agent.